**Q: I'm assuming srt-proxy times out every idle connection, so a misbehaving client can't just sit on one forever. Correct?**

Not for plain connections. `srt-proxy`, the standalone HTTP proxy mode of Anthropic's Sandbox Runtime, does bound the memory and CPU a client can make it spend. It also bounds how long a tunnel (a TLS-terminated CONNECT) holds its slot while no request moves on it. A plain connection has neither a request-head deadline nor an idle deadline. A client can keep one open indefinitely by sending nothing at all, or by sending half a request head and stopping. The number of plain connections is not capped either; the 256 limit counts only TLS-terminated tunnels.